**Reviewers nobody invited to the telescope pipeline**

Image-stacking code for an amateur astronomy service measurably improves when Claude Sonnet 5.5 works at `max` effort, the highest setting for how much it thinks. Once the checks pass, though, the model launches subagents, helper agents supplied by the developer's harness, to review its work.

At `xhigh` and `max`, this system prompt text directs the thoroughness to the task itself:

```text
When the work the user asked for is done and its checks pass, stop and report. Don't start extra rounds of review or hardening on your own, and don't launch reviewer subagents unless the user asked for a review. If you think a deeper review is worth doing, say so at the end.
```

In testing on coding tasks at `max` effort, it stopped Claude Sonnet 5.5 from launching reviewer subagents and cut session cost by about a third, with no change in quality. Review rounds that the main agent starts on its own become less frequent but don't disappear entirely.